**Input styles of the Multi-Agent Research System demo**

The Multi-Agent Research System, the Python `research-agent` demo in `anthropics/claude-agent-sdk-demos`, accepts two kinds of request. One is a plain-language query, such as "What are current trends in renewable energy?". The other is a slash command, an input starting with `/`, followed by an argument:

```
/competitive-analysis Tesla
/market-trends artificial intelligence
```

In these examples, `Tesla` is the company to analyze and `artificial intelligence` is the industry to research.